The `description` field of a Claude API tool specification is crucial for helping Claude understand when to use your function. Best practice is to aim for 3-4 sentences. Those sentences should explain what the tool does, describe when Claude should use it, and say what kind of data it returns. The field sits alongside `name` and `input_schema`, the two other main parts of the specification.